**Q: What's the bare minimum I have to send to create a memory store on Bedrock? I assumed I'd need to specify storage settings and a description up front.**

You don't need either. For Managed Agents in the Claude API beta on Amazon Bedrock, the Create a Memory Store endpoint (`POST /anthropic/v1/memory_stores`) has a single required body parameter, `name`. A memory store is a named container for agent memories, and this body is enough to create one:

```json
{"name": "User Preferences"}
```

The other three body parameters, `backend`, `description` and `metadata`, are optional. Two headers are also listed as optional for this endpoint: `anthropic-version`, which takes a string, and `anthropic-beta`, which takes an array of beta values. If you skip `backend`, the store uses `{"type": "managed"}`.